**Q: I script everything. I'm assuming the `quickdesign` CLI keeps machine-readable output separate from its log messages, so piping it somewhere is safe. True?**

True. @quickdesign/cli is built with pipelines in mind, and its README lists this behavior under the label "Ship-ready." Results are written as JSON to stdout, while diagnostics go to stderr, so the two streams stay apart. The CLI also returns exit codes intended for use in pipelines.

When a person is reading the output at the terminal instead of a script, the optional `--human` flag switches to pretty-printed output:

```bash
quickdesign spy brands --search "Kizik" --human
```

In scripts, leave the flag off to get JSON on stdout.